A platform engineer at a logistics company runs several MCP servers on the company's internal network, where nothing outside can connect to them. She wants Anthropic to be able to reach those servers, and she wants to refer to that connection from the Terraform configuration her team already maintains.

An MCP tunnel is what lets Anthropic reach MCP servers inside a private network. The Anthropic Terraform provider, installed from the source address `anthropics/anthropic`, represents such a tunnel with the data source `anthropic_beta_tunnel`. She can declare it with the tunnel's ID and then read attributes such as `domain` and `display_name`:

```hcl
data "anthropic_beta_tunnel" "warehouse" {
  tunnel_id = "tnl_..."
}
```

The provider is in public beta, so breaking changes may require updates to her configuration. Tunnels work only for organizations that Anthropic has enabled.